**The `identifier` of a Docker/OCI package**

`identifier`, in a package entry with `"registryType": "oci"` in an MCP Registry `server.json`, holds the image reference in the format `registry/namespace/repository:tag`. Valid examples include `docker.io/user/app:1.0.0`, `ghcr.io/user/app:1.0.0` and `quay.io/myorg/my-mcp-server:1.0.0`. A digest may stand in for the tag. The MCP Registry is in preview, so breaking changes can happen before general availability.

```json
"identifier": "ghcr.io/user/app:1.0.0"
```